**FAQ for an AWS team adding Claude Haiku 4.5 to existing InvokeModel code**

**Our services already call Amazon Bedrock through InvokeModel. Can they reach Claude Haiku 4.5 that way?**
Yes. InvokeModel is one of the APIs on Bedrock's `bedrock-runtime` endpoint, and Claude Haiku 4.5 is available there.

**One service uses Converse instead. Is it covered?**
It is. Converse belongs to the same `bedrock-runtime` endpoint, so Claude Haiku 4.5 can be called from it too.

**What do we pass as the model?**
IDs on this endpoint are Bedrock-style. For Claude Haiku 4.5 the string is `global.anthropic.claude-haiku-4-5-20251001-v1:0`.

**Where is this route documented on Anthropic's side?**
The Claude Platform guide to using Claude on `bedrock-runtime`, for both InvokeModel and Converse, is at https://platform.claude.com/docs/en/build-with-claude/claude-on-amazon-bedrock-legacy.

**An engineer wants to read how the model was tested before we build on it. What should we send?**
Send the Claude Haiku 4.5 system card, https://www.anthropic.com/claude-haiku-4-5-system-card. A system card describes a model's safety evaluations and deployment decisions, and this one covers Claude Haiku 4.5 specifically.

**Is there anything to weigh before starting new work on this model?**
Its lifecycle status matters. Claude Haiku 4.5 is active but legacy, with retirement set for no earlier than October 15, 2026. Claude Haiku 5.5 is the current Haiku model, and Anthropic advises users of Claude Haiku 4.5 to consider migrating to it.